The payload of a Zoom Cobrowse SDK JSON Web Token (JWT) has six required fields, per the Zoom plugin's get-started guide:

- `app_key`: the Zoom SDK Key, not the API Key
- `role_type`: the user role, `1` for customer and `2` for agent
- `iat`: the token issue timestamp (epoch)
- `exp`: the token expiration timestamp (epoch)
- `user_id`: a uniquely identifiable user ID
- `user_name`: the user name, at most 80 characters